**Starting a Claude Code cloud session without a repository**

Selecting a repository is no longer required to start a cloud session, provided that the session uses an environment hosted by Anthropic. The change appears among the cloud session entries in the changelog for Claude Code 2.1.318, where the new choice is called the No repository option.